**My Slack channel setup call to the Claude Tag API failed. Does the channel exist now or not?**

If you received a channel setup error, it was set up. In the Claude Tag API (beta, for Claude Enterprise organizations only), a setup request runs in two steps: it first sets the Slack channel up, and then it applies the settings you sent. A channel setup error tells you that step one succeeded and step two did not.

These errors have codes beginning with `slack_channel_set_up_`, found in `error.details.error_code`. The response also gives you the new channel's ID in `error.details.slack_channel_id`. After a refused setting or a missing environment, you can correct the setting and change that channel's settings. After the `409` conflict code, don't rely on the ID, because an overlapping change might have removed or replaced the channel.